**Q: Is there anything that lets Claude handle my virtual payment cards?**

Yes. Privacy.com has a plugin listed in the Claude marketplace, at claude.com/marketplace/plugins/privacy. Its tagline is "Manage virtual cards and track your spending patterns," and both jobs are done directly from Claude. On the card side, the plugin can create new virtual cards and change settings on existing ones. On the spending side, it includes a list_transactions tool alongside its card tools. The listing page has an "Add to Claude" button, which opens in a new tab.